**Did PayPal just mandate Claude for everyone, or did employees get to try other AI tools?**

PayPal's own account points away from a mandate. In a quote in its Claude case study on claude.com, PayPal said: "In 2025, we gave our employees access to the leading AI tools and let the results speak for themselves." The quote continues: "What tells me Claude has become a trusted collaborator at PayPal is that our people now turn to it as an everyday thought and execution partner." By PayPal's telling, the evidence of trust was that employees came to use Claude that way day to day.